For a social media post to fit where it will appear, Claude first needs to know whether it is for Facebook, Instagram, Twitter/X or LinkedIn, and the user supplies that choice. Format and length follow the platform, and emoji use follows both platform and brand. The opening line carries a hook, the post contains an engagement prompt or call to action, and Claude proposes 3-5 relevant hashtags. Those requirements are written into draft-content, a skill in the marketing plugin that Anthropic publishes in its GitHub repository anthropics/knowledge-work-plugins.